**Where Claude Code substitutes skill directory variables**

`${CLAUDE_SKILL_DIR}` (the folder holding a skill's `SKILL.md`) and `${CLAUDE_PROJECT_DIR}` (usually the directory the session started in) are substituted by Claude Code in two places. One is the skill's markdown content, and the other is Bash rules in the `allowed-tools` frontmatter. In plugin skills, `${CLAUDE_PLUGIN_ROOT}` and `${CLAUDE_PLUGIN_DATA}` are substituted in those same two places. A Bash rule with a variable looks like this:

```yaml
allowed-tools: Bash("${CLAUDE_SKILL_DIR}/scripts/render.sh" *)
```